**Adjusting text on its way into and out of a session**

Before a `user.message` event leaves your client, and after an `agent.message` event arrives, your code holds the text and can act on it. In Claude Managed Agents (beta) those are the moments for work that the Claude Agent SDK used to do automatically, because Anthropic now runs the loop and a few SDK conveniences fall to the client. The SDK features rebuilt at these two points are output styles and slash commands.